**Q: I've written Airflow pipelines for years and I'm wary of generated code. What does Astronomer Data Agents offer for writing DAGs carefully and for working out why one broke?**

The Claude marketplace listing for Astronomer Data Agents counts both among the plugin's key capabilities. For writing a DAG, Apache Airflow's definition of a pipeline, it describes a structured authoring workflow with validation checkpoints. For a broken pipeline, it describes deep failure diagnosis with root cause analysis. The listing's own sample request for the diagnosis side is "Debug why my etl_pipeline DAG failed last night", where `etl_pipeline` is the name of the failing DAG.